When an inbound NDA from a startup has problems, proposing the company's own form is often quicker than marking up the startup's draft with redlines. The suggested move is summed up as "let's use ours", and it rests on the claim that startups will usually accept the company's paper. Anthropic's commercial-legal plugin makes this point in the counterparty context guidance of its nda-review skill, published in the claude-for-legal GitHub repository.